**Decision guide: which GET to call for Zoom Team Chat reports, files and space channels**

Several retrieval endpoints in the Zoom Team Chat API sit on nested paths. This guide uses the Team Chat reference of the partner-built Zoom plugin in anthropics/knowledge-work-plugins, which gives each operation's method, path and operation ID. All paths follow the base URL `https://api.zoom.us/v2`.

**If you want a report on chat sessions,** call `GET /report/chat/sessions`. The operation ID is `reportChatSessions`, and the path contains no ID.

**If you want a chat message report,** call `GET /report/chat/sessions/{sessionId}`, known as `reportChatMessages`. The path needs a session ID. These two GET operations make up the whole Reports tag, and they begin with `/report/chat` rather than `/chat`.

**If you want to know which legal hold files a matter has,** call `GET /chat/legalhold/matters/{matterId}/files`. A matter is the item that the Legal Hold endpoints manage, identified by `{matterId}`. The operation ID is `listLegalHoldFiles`.

**If you want the files themselves,** append `/download` and call `GET /chat/legalhold/matters/{matterId}/files/download`, whose operation ID is `downloadLegalHoldFiles`. Listing and downloading share the GET method and differ by that last path segment.

**If you want the channels in a shared space,** call `GET /chat/spaces/{spaceId}/channels`, which is `listSharedSpaceChannels`. The method matters on this path, because `PATCH /chat/spaces/{spaceId}/channels` is a different operation, `updateSharedSpaceChannels`, and it moves shared space channels.

Scope names are defined per operation and frequently use granular names, according to the reference, so look up the exact scopes on the Zoom API Hub operation page before writing the call.